**Q: One custom tool call in my Claude Managed Agents session never completes. My worker thread died on an exception. Does the server notice? Async tools are on, and I'm using the Python SDK.**

The call waits until it has an answer, so your thread has to send one even on failure. Catch the exception and report it, as Anthropic's example client does:

```python
try:
    text, is_error = run_custom_tool(call) or "(no output)", False
except Exception as error:
    text, is_error = f"{call.name} failed: {error}", True
client.with_options(max_retries=100).beta.sessions.events.send(session.id, events=[{
    "type": "user.custom_tool_result",
    "custom_tool_use_id": call.id,
    "content": [{"type": "text", "text": text}],
    "is_error": is_error,
}])
```

`run_custom_tool` is your own code and returns text. The agent reads the failure string, so consider what your exception messages say. A tool that succeeds but returns nothing is reported as "(no output)" with `is_error` False.